**Instruction price in a cost-reduction hill-climb**

An instruction's price is what a proposed piece of prompt text would itself add to a Claude-powered app's bill. It equals the instruction's input tokens per request times the number of requests in each eval case. In an eval hill-climb (repeated rounds of change and re-measurement against a fixed eval) whose goal is lower cost, this figure is set against the saving the change is predicted to bring. Some candidates fail that comparison and are dropped without an eval round being run on them.